**Why reported usage can miss part of a resumed turn**

A usage report built only on the `usage` field can leave something out when a turn was served by two or more models, since the field then reflects the last model alone. This applies when the Claude SDK resumes a Resumable Messages (beta) turn automatically. With a single model, the field already gives the turn's total. To see every model that took part, read `usage.iterations`.